**Q: Isn't the Session idle timeout in Claude for Government capped at 96 hours? I saved a bigger number long ago and assumed it did nothing.**

The 96-hour cap is out of date. Claude for Government release 2026.11.17.1 raised the longest **Session idle timeout** that a tenant administrator can set from 96 hours to 28 days, which is 40,320 minutes. Your old value matters now: with that release, a value above 96 hours that was already saved began to take effect, up to 28 days. Review the setting and confirm that the saved number is the timeout you want, since it may now allow longer idle sessions than it did before that release.